**Besides picking which Claude model runs, what else can I tune through the `model` field of a Claude Managed Agents agent?**

Three things, once you write `model` as an object rather than a bare ID string. Next to `id`, the object accepts:

- `effort`, the effort level.
- `speed`, which selects fast mode and applies only to a model that has fast mode.
- `inference_geo`, the geography that serves the agent's model requests. It applies only to a model that supports geographic inference pinning, and other models return a 400 error.

Each line below is a valid `model` value:

```json
{"id": "claude-opus-5-6", "effort": "high"}
{"id": "claude-opus-5-5", "speed": "fast"}
{"id": "claude-opus-5-6", "inference_geo": "us"}
```

All three settings are optional, and the create or update response fills omitted `model` fields with their defaults.